**Reading INC-2015: a walkthrough of a fictional incident thread in the On-Call Kit**

Anthropic's GitHub repository anthropics/oncall-kit, the On-Call Kit, includes a made-up incident thread at `test-fixtures/corpus/threads/INC-2015.md`. Its heading reads "INC-2015 — 2026-05-23 (FICTIONAL — test fixture)", so the responder, the date and the technical details describe no real incident. The thread follows one invented problem from the first alert to its close.

1. **Alert.** At 11:17 on the fictional date, an account called `alerts-bot` posts that `mq-depth` is firing and points to #ci-alerts.
2. **Acknowledgement.** The invented responder, Priya Shah, replies "on it."
3. **Investigation.** She names the `mq.depth` panel and the coordinator logs, along with this search:

```
grep 'lease\|lock' coordinator.log
```

4. **Deploy check.** She notes that she checked the releases feed for whether a deploy touched the coordinator in the window.
5. **Root cause.** Her conclusion is "depth alert: upstream CI slowdown backpressure."
6. **Fix.** The remedy is recorded as "waited; tuned batch size."
7. **Resolution.** A last message marked +33m says that metrics are back to baseline and that she is resolving the incident.

Every message is a single line, and only two participants appear: the bot that raises the alert and the one fictional engineer who handles it. The thread is test data inside a repository whose README describes it as a reference implementation that is not maintained and does not accept contributions.